**`scopes` in access-token mode**

`scopes` is a space-separated string in the Claude Desktop on 3P `inferenceGatewayOidc` object (deprecated, still working). When `bearerTokenType` is `access_token`, it needs the API scope of your gateway, proxy or server. Microsoft Entra ID derives the token's audience from the scopes, so with Entra ID add the server's API scope, for example `api://<server-app-id>/.default`. In this mode the app adds `offline_access` unless `appendOfflineAccess` is turned off.

```json
"bearerTokenType": "access_token",
"scopes": "api://<server-app-id>/.default"
```